One retry policy covers every encryption-key failure in a pet-adoption listing writer: wait, and assume the work gets done eventually. Its developer uses the Messages API for single listings and the Message Batches API for weekly rewrites, and wants to know where that assumption breaks.

On Claude Platform, retry behavior follows the reason a workspace can't use its customer-managed key (CMEK), the customer-held key Anthropic encrypts data with (accessed through Enterprise Frontier Safeguards, in beta, or Enterprise Data Controls).

- **Key management service unreachable, Messages API:** requests return a 503 with `cmek_key_unreachable`, and the app can retry them.
- **Key management service unreachable, Message Batches API:** the API retries on its own until the key is available or the batch expires.
- **Key revoked or disabled:** requests that failed in the meantime aren't retried, even after the key is re-enabled.

Waiting alone works only for batches during an outage, before they expire.